**All our on-demand runners die after about a minute, and then the hook fires again for the same session. Where should I look first?**

Check whether your `spawn-runner` hook waits for the runner it starts. In a Claude Code self-hosted environment (public beta on Team and Enterprise plans), the orchestrator runs that hook to start on-demand runners and stops it when `--hook-timeout` ends. The default is 60 seconds, so with a custom value the runners stop that long after the hook starts. To confirm, search the orchestrator's log for this line on every spawn request:

```
timed out after 60000ms, sending SIGTERM to process tree
```

The number `60000` is your `--hook-timeout` expressed in milliseconds. If the line shows up each time, change the hook to submit the runner to your platform and exit 0.